**Briefing: Enterprise-Tier Authentication and Access Controls for AI Agents**

**Context.** Anthropic's guide "Zero Trust for AI agents" organizes its controls into Foundation, Enterprise and Advanced tiers, and says Enterprise is where most organizations should aim. Advancing from Foundation means strengthening existing controls rather than replacing them. This briefing covers three Enterprise controls.

**How agents prove identity to services.** The Enterprise capability is mutual TLS with certificate pinning. Certificates are validated on both sides of a connection, client and server. Expected certificates are pinned as a defense against man-in-the-middle attacks, and certificate transparency monitoring is implemented as well.

**How access decisions are made.** Enterprise uses attribute-based access control (ABAC) with context-aware policies. Authorization takes in attributes of the request, among them time, location, data sensitivity and risk score, and permissions shift dynamically as context changes. The guide's example is an agent limited to operating hours, which prevents it from being exploited outside those hours.

**How long elevated access lasts.** Privilege scoping, which governs when permissions apply and for how long, becomes dynamic privilege adjustment based on task requirements. An agent's permissions rise only when a particular task calls for them and fall back to baseline once that task is complete. All privilege changes are logged. The guide offers a familiar comparison: an operating system asks for an administrator password, then returns to standard permissions afterward.